**Q: I'm sketching the flow for a CLI app where Claude uses tools from an MCP server. At which points does my code actually touch the MCP client?**

Your application code uses the Model Context Protocol (MCP) client at two key moments.

The first is tool discovery: your code uses the client to get the list of tools available on the MCP server, and it sends that list to Claude. The second is tool execution: when Claude requests a tool, your code uses the client to execute that tool on the MCP server.

In the Python project from the Claude Academy course "Claude with Amazon Bedrock", these two moments match the two essential functions of the client class, `list_tools` and `call_tool`.